**Pocket card: five checks before the first click**

Run through this card each time you sit down to configure Enterprise Frontier Safeguards (EFS, beta) on Claude Models on Google Cloud (Anthropic managed).

**Check 1: your role.** You hold `roles/claude.admin` on the Google Cloud project whose organization will use EFS.

**Check 2: access.** The organization already has access to EFS. Getting access can change settings that can't be changed back, so read what it changes beforehand.

**Check 3: your way in.** Start from Google Cloud:

1. Go to https://console.cloud.google.com/agent-platform/claude-platform.
2. Select your project.
3. Select **Anthropic managed**.
4. Click **Open Claude Console**.

Follow Claude Console links only after these steps. A link lands in whichever Anthropic organization the browser is signed in to.

**Check 4: the organization on screen.** Open **Settings** > **Organization** and find the **Google Cloud project number** row. The value must be your project's number. The project's ID is a different thing and isn't what you compare. When the row is missing altogether, you're probably looking at another organization, so repeat Check 3.

**Check 5: the target workspace.** If the organization has a Legacy Zero Data Retention (ZDR) arrangement, plan on a new workspace and select the **Enterprise Frontier Safeguards** card as part of creating it. An existing workspace on **Legacy ZDR** can't take that card in the Claude Console.

With all five checks passed, the work itself comes in three parts: add your storage bucket and encryption key as cloud resources, turn on EFS for the workspace, and then check the setup.